# Troubleshooting the Claude widget on Android

**I can't work out where to add the Claude widget.**

Start by confirming the operating system version, because the Claude Android widget requires Android 8.0 Oreo or a later release. On a supported device, the widget is added from the home screen itself. Touch and hold an empty area of the home screen, tap "Widgets", then find and tap "Claude". Drag the widget to the location you want and release it to place it.

**I tapped the microphone button and was asked for permission.**

That request is expected. The microphone button on the Claude widget starts a new chat and begins voice dictation, which lets you speak to Claude. You may need to grant voice permissions if you haven't done so already.

**An explanation appeared when I tried to dictate.**

Nothing has gone wrong. The first time you use voice dictation from the widget's microphone button, a brief explanation appears describing how automatic recording works. It is tied to first use of the feature, and it is separate from the request for voice permissions, so a first attempt at dictation may involve both.

**The microphone button put me in a new chat.**

This is how the button is designed to behave. On the Claude Android widget, tapping the microphone starts a new chat and begins dictation there.